**Giving the harness something it can intercept**

An application's security boundary and UX surface are things Claude doesn't necessarily know, according to Anthropic's April 2, 2026 article on agent harness design. Claude emits tool calls, and the harness around it handles them. With a bash tool, Claude can do a great deal programmatically, yet every action arrives at the harness as one identically shaped command string. To audit, render, gate or intercept a particular action, the harness benefits from typed arguments and a hook for that action. It gets both when the action is promoted to a dedicated, or declarative, tool.